**One of our customers buys Claude through a cloud marketplace. They linked without trouble, so doesn't that prove we can bill them?**

No, a successful link doesn't establish that. For linked billing on the Claude API (beta), where your OAuth app charges requests to a customer's Claude organization, that organization has to pay Anthropic directly. Some organizations billed through a cloud marketplace get through the linking step, and afterward each request that you bill to them is refused with `403 user_profile_not_billable`.

The organization's status isn't visible from your side. Ask the customer how their organization pays for its Claude API usage to learn whether eligibility is the cause.